After a botched data import at a ticketing company on Claude Enterprise, an engineer wants a small script that finds a colleague's Claude Code session from last week and prints what happened in it.

The Compliance API has endpoints for this, all called with a Compliance Access Key and the `read:compliance_user_data` scope. For Cowork and Claude Code sessions on users' machines, three were added in beta for Claude Enterprise organizations on August 11, 2026:

```
GET /v1/compliance/apps/sessions/local                        # list across the organization
GET /v1/compliance/apps/sessions/local/{session_id}           # one session's metadata
GET /v1/compliance/apps/sessions/local/{session_id}/messages  # its transcript
```

The script lists sessions, picks the ID and fetches the messages. Had the import run in a Cowork session started on claude.ai web or mobile, it would use the two endpoints added in beta for Claude Enterprise organizations on August 3, 2026:

```
GET /v1/compliance/apps/sessions/remote                        # list
GET /v1/compliance/apps/sessions/remote/{session_id}/messages  # transcript
```